**Can a null `stop_details` rule out a refusal in Managed Agents?**

*In my Managed Agents logs, normal turns always show `stop_details` as `null` when the session goes idle. So I figured I'd take a shortcut: null means fine, anything else means look closer. Good enough?*

Your observation is right, but the shortcut isn't. On the `session.status_idle` event, `stop_details` is `null` for every turn that wasn't refused. It can also be `null` for a turn that was refused, so a `null` value doesn't tell the two cases apart.

When `stop_details` is `null`, go on to read `stop_reason.type`, and handle the turn as refused if it's `"refusal"`. When `stop_details` is present, a `type` of `"refusal"` identifies the refusal. Managed Agents support for streaming refusals is in beta on the Claude API and Claude Platform on AWS.